**Q: How does Mid-Ohio Food Collective's support staff use Claude when something breaks?**

They open Claude chat and ask it to look through the code. Mid-Ohio Food Collective builds FreshTrak, a software platform used by pantries, soup kitchens, shelters and food banks, and its technical support team handles the problems that come up. When something unusual breaks, team members ask Claude to search the FreshTrak codebase for the likely cause. Anthropic's case study of the food bank says this gets the support team to the source of an issue faster.